The model selector in the Claude apps lets a user switch from the current model to another available one. It opens with a click on the name of the model in use. Where that name appears depends on the platform: below the text input on web and desktop, and at the top of the screen on mobile.